**Is SEP-1302 still the rulebook for MCP community groups?**

*I found SEP-1302 while reading about MCP governance. Can I treat it as the current word on things?*

Read it as history. SEP-1302, titled "Formalize Working Groups and Interest Groups in MCP Governance", is a SEP (a proposal document) for the Model Context Protocol on the Standards Track. Its author is tadasant, it was created on 2025-08-05, and it lists no sponsor. Its status is Final, which means it is preserved as a record of the design as it was accepted. Changes made to the protocol after finalization do not appear in it, so for authoritative requirements you should consult the current MCP specification and its changelog.